After a startup has designed its product management processes, something still has to operate them. Sprint ceremonies must be scheduled, and incoming bug reports must reach the right place. Weekly metrics have to be compiled from connected data sources, while the feedback loop that carries user signals into product decisions needs upkeep. Anthropic's Founder's Playbook calls this the operational layer and advises Launch stage (post-MVP) founders to build and run it with Claude Cowork.